**Claude Code before and after: terminal behavior in 2.1.181 to 2.1.185**

Three Claude Code releases changed what a user sees while waiting for a response and how some keys and clicks behave. The table sets each earlier behavior beside its replacement.

| Area | Earlier | Changed behavior | Version |
|---|---|---|---|
| Stream-stall hint text | "No response from API · Retrying in …" | "Waiting for API response · will retry in …" | 2.1.185 |
| Silence before the hint | 10s | 20s | 2.1.185 |
| Connection drop mid-thinking | Showed "Connection closed while thinking" | Retries automatically | 2.1.181 |
| Long paragraphs | Waited for the first line break | Appear line by line | 2.1.181 |
| Esc in `/config` | Reverted | Saves and closes | 2.1.183 |
| Startup "setup issues" line | Shown under the logo | Removed | 2.1.183 |

The stream-stall hint is the message shown when a streaming response goes silent, and 2.1.185 doubled the delay before it appears. With the startup line gone, configuration issues are found by running `/doctor` or using `--debug`. In `/config`, Enter and Space both change the selected setting as of 2.1.183.

Version 2.1.181 made other changes that have no row above. It upgraded the bundled Bun runtime to 1.4. In the subagent panel, which lists helper agents, idle entries now hide after 30 seconds and the list stops at 5 rows with scroll hints. Opening a URL in fullscreen mode began to require Cmd+click on macOS or Ctrl+click, which matches native terminal behavior.